**A teammate pasted a 64-character string and called it our MCP tunnel's "fingerprint." What is that, and what do I do with it in Claude Enterprise?**

It's the SHA-256 fingerprint of the certificate authority (CA) that one install of the tunnel stack uses, written as 64 hexadecimal characters. Open the tunnel's page, look under **Certificates**, and find the CA that matches. That CA belongs to the install your teammate printed it from.

The string speaks for that install only, so print one for each install. Do it before you ask an Owner (Owner or Primary Owner) to revoke a CA, because requests fail immediately on any install still using a revoked CA until an Owner adds it again or you replace it.